Pre-publish configuration of a Sign in with Claude OAuth app (beta) covers three items. Settle on the final hostname for the homepage. Register every redirect URI, meaning each address that the browser returns to after sign-in. If the app is a confidential client, one whose back end authenticates it, set up client authentication. The first two deserve care now because later changes can start a review and limit sign-in, and a redirect URI added then must be on a proven domain.